**Q: I've started building a small app on the Claude API. Is there a dashboard somewhere for my keys and for seeing what I'm spending, or is that all done through code?**

Yes, the place you want is the Claude Console. It's the tool for developers who build with the Claude API, and it covers three jobs: managing your API keys, keeping track of your usage, and handling billing. Your app talks to the Claude API, while the account side of that work (keys, usage, and billing) lives in the Console. When you have a question about any of those three things for your API project, go to the Claude Console.